A busy advisor takes on several new leads a month, and his office has two contact systems. He has just said which one holds new leads and would rather not repeat that answer every time.

The prospect-intake skill in Anthropic's Claude for Financial Advisors plugin has Claude offer a way to save the choice once the advisor names the book-of-record CRM. The offer opens the reply that takes the answer, before Claude's first call to the named CRM. The advisor pastes this line into Settings → General → Instructions for Claude, filling in the CRM's name:

```
For new prospects, treat [CRM] as the book of record. Don't ask me to choose again.
```

The pasting is the advisor's job. The skill notes that Claude can't write those settings, so it must never offer to save the choice itself or say that it has.